Compaction, which stops a long Claude conversation from carrying its whole history forward, creates a natural break: the first request after it is a good moment for changes that invalidate the prompt cache. One exception applies. On models that run the prefix check, editing the system prompt or `tools` can draw a 400 error even on that request. For those models, send such changes in `messages`, provided your platform supports doing so.